**Must I add a code execution tool for dynamic filtering in web search?**

I heard `web_search_20260209` on the Claude API depends on code execution. Do I declare that tool myself?

**Answer:** You don't need to. The `_20260209` and later versions of web search and web fetch do use code execution internally to apply dynamic filters to search results, but when dynamic filtering runs, the API provisions code execution for the request automatically. Both web tools share a single execution container.

Including a `code_execution` tool of your own is allowed, with a version condition: it has to be `code_execution_20260120` or later. The API rejects older code execution versions when they appear alongside these web tool versions.